# How to Load the Zoom Video SDK UI Toolkit from a CDN

These steps follow the `ui-toolkit/web` skill in the partner-built Zoom plugin (anthropics/knowledge-work-plugins). They put Zoom's prebuilt video interface on a web page with no build step.

**1. Check the browser.** The skill lists support for Chrome 78+, Firefox 76+, Safari 14.1+ and Edge 79+.

**2. Load the stylesheet and script, then join.** Both files come from `https://source.zoom.us/uitoolkit/2.3.5-1/`, and the toolkit is read from `window.UIToolkit`.

```html
<link rel="stylesheet" href="https://source.zoom.us/uitoolkit/2.3.5-1/videosdk-zoom-ui-toolkit.css" />
<script src="https://source.zoom.us/uitoolkit/2.3.5-1/videosdk-zoom-ui-toolkit.min.umd.js"></script>

<div id="sessionContainer"></div>

<script>
  const uitoolkit = window.UIToolkit;
  
  uitoolkit.joinSession(document.getElementById('sessionContainer'), {
    videoSDKJWT: 'your_jwt',
    sessionName: 'my-session',
    userName: 'User',
    features: ['video', 'audio', 'chat']
  });
</script>
```

**3. Choose features.** The example enables three of the nine that the skill lists:

- `video`: video layout, sending and receiving video
- `audio`: the audio button, sending and receiving audio
- `share`: screen sharing
- `chat`: in-session messaging
- `users`: participant list
- `settings`: device selection and virtual background
- `preview`: camera and microphone preview before joining
- `recording`: cloud recording, which needs a paid plan
- `leave`: the button to leave or end the session

**4. React to the session.** `uitoolkit.onSessionJoined(callback)` and `uitoolkit.onSessionClosed(callback)` register listeners, and they are matched by `offSessionJoined(callback)` and `offSessionClosed(callback)`.

**5. Close it.** The counterpart of `uitoolkit.joinSession(container, config)` is `uitoolkit.closeSession(container)`, which takes the container element alone.